The Claude app's **Messages** tab in Slack and Slack's assistant panel both count as direct messages for Claude Tag, although neither looks like a DM. As a result, the seat message "Your Claude account is connected, but it doesn't have access in this organization yet" can appear in either place, even when the user believed they were in a channel. That message means the user's seat doesn't qualify for one-to-one DMs; mentions of `@Claude` in a real channel are unaffected by seat type.